# GxP and 21 CFR Part 11 in Life Sciences AI

Life sciences organizations govern AI under frameworks that other industries never encounter. Anthropic's Enterprise AI Transformation Guide for Life Sciences draws a design conclusion from this: compliance belongs in the architecture from day one. Adding it after deployment is costly, the guide says, and sometimes cannot be done without rebuilding.

Among the frameworks the guide considers most likely to apply are GxP and 21 CFR Part 11. GxP stands for Good Practice, and its expectations apply to software that supports regulated development and manufacturing. Where electronic records and signatures are involved, such software must also meet 21 CFR Part 11. The guide reduces these obligations to three practical outcomes: validated systems, controlled changes and complete audit trails.

Validation, in the guide's account, is scaled to risk. It should be appropriate to the risk of the system in question, and it should produce documented evidence that the system does what it is intended to do.

An audit trail shows who did what and when. Anthropic names three qualities that such a trail should have: it should be tamper-evident, attributable and readily searchable.

Controlled change is handled through change control, which documents and reviews modifications before they reach a regulated environment. As with validation and audit trails, the guide's instruction is to build for it from the start.